**May my client run this call yet? (Claude Managed Agents)**

Receiving a request to run a custom tool is not the same as being cleared to run it. Each `agent.custom_tool_use` event in Claude Managed Agents carries a verdict: `allow` clears the call, while `ask` requires a `user.tool_confirmation` from you, with execution following only your approval. The verdict is in the field `evaluated_permission`. If you use Amazon Bedrock or a self-hosted Claude Managed Agents server, give one or more of the agent's custom tools a `permission_policy`; an agent without one produces events that omit the field.